A game studio uses several cooperating agents in one session to build quest content, with helpers for dialogue and for item stats. The stats helper sometimes stops to call the studio's own balancing tool, and the developer is planning a separate watcher for every helper just to catch those moments. In a multiagent session on Claude Managed Agents (beta), the server cross-posts a subagent's blocking events to the primary thread.

A blocking event is a tool call that can pause the work until the application answers, such as an `agent.custom_tool_use` call, or an `agent.tool_use` or `agent.mcp_tool_use` call that needs confirmation under a permission policy. Because these show up on the primary thread, the studio's code can notice a helper's pending call there. The answers are `user.tool_confirmation` when `evaluated_permission` is `ask`, and `user.custom_tool_result` once an allowed custom tool has been run.